# Decision Guide: Which Route Does an Edit to the MCP Governance Working Group Charter Take?

Core Maintainers approved the charter of the Model Context Protocol (MCP) Governance Working Group (WG) on 2026-10-11. The initial version was dated 2026-05-06, and on 2026-10-08 it was aligned with the Working Group and Interest Group (WG/IG) model from 2026-09. An edit to the charter takes one of two routes.

**Route A, autonomous.** Editorial fixes may land without further approval. They are limited to typos, broken links and rewordings that keep the meaning.

**Route B, amendment.** Every other change follows the charter amendment process that all MCP groups share, in which a Lead or Core Maintainer proposes and Core Maintainers approve. The Governance WG adds an ordering: WG consensus comes first, and Core Maintainer approval follows.

| Proposed edit | Route | Reason |
| - | - | - |
| Correct a misspelled word | A | It is a typo. |
| Replace a broken link | A | Link repairs are editorial. |
| Rephrase a sentence with the same meaning | A | No rule changes. |
| Alter the scope of an existing rule | B | The change is substantive. |
| Name a new Lead in the Leadership table | B | The table is part of the charter. |

The last case carries an extra check. The org-diversity invariant permits no more than 2 Leads from any single organisation, and it is enforced when a Lead is selected. Keeping it intact throughout the term is also one of the group's six-month success criteria (by 2027 Q2), so a candidate who would be an organisation's third Lead cannot be selected.